**Forum thread: answer length swings widely since upgrading to Claude Opus 4.8**

**Question.** Our gardening app shows Claude API responses in a small card. After we moved from Claude Opus 4.7 to Claude Opus 4.8, "when do I plant garlic?" gets two lines, while "plan my vegetable beds for the year" overflows the card. Is our old prompt broken?

**Accepted answer.** Probably not. Prompts written for Claude Opus 4.7 perform well on Claude Opus 4.8 with no edits. What you describe is how Claude Opus 4.8 sizes its output: it judges the complexity of each task and sets the length accordingly, with no fixed verbosity. Simple lookups usually come back shorter, and open-ended analysis much longer.

Your layout depends on a certain length, which is the situation where prompt tuning might be needed. Start with a general instruction:

```text
Provide concise, focused responses. Skip non-essential context, and keep examples minimal.
```

**Follow-up.** That helped, but it still over-explains basics like what compost is. Should I add a list of things it must not do?

**Answer.** An added instruction can prevent a specific pattern like that. For Claude Opus 4.8, positive examples tend to be more effective than negative examples or "do not" rules, so paste in a couple of card-sized answers written the way you want them.

**Another reply.** While you are testing, try different values of the effort parameter, which trades intelligence against tokens, speed and cost. Claude Opus 4.8 is especially strong at knowledge work, vision, memory tasks and long-horizon agentic work, and effort is likely more important for it than for any previous Opus. Experiment with it actively as part of the upgrade.